**Questions new reviewers ask about deadlines and second attempts**

These answers cover Enterprise Frontier Safeguards, which is in beta. A Safety Case is Anthropic's request that your team investigate a set of messages. A response file is the JSON finding that you write to `review-responses/<case_id>.json` in your Case bucket (in Google Cloud Storage, `<organization ID>/review-responses/<case_id>.json`). You have 7 calendar days to respond.

*Must Anthropic read my file before the 7 days end?*

No. What matters is when you write it. A valid file written inside the 7 calendar days counts, and it still counts if Anthropic gets to it afterward. The condition is validity.

*Will I hear about it if my file has a mistake?*

Anthropic doesn't report invalid files. Your signal is the Safety Case file itself: if `status.type` still reads `open` a day after you wrote your response, go through the validity rules and replace the file. Among those rules, the `case_id` field matches the file name, no field outside the defined set appears, every `item_id` in `verdicts` belongs to the Safety Case, and the JSON is at most 256 kB with no byte order mark.

*Can I change my determination later?*

Only until Anthropic reads a valid response. The first valid one that it reads is the one that counts, and it can't be changed.

*What if I upload a new file to a closed Safety Case?*

Anthropic ignores it. Once closed, a Safety Case stays closed, and no later file reopens it.